**Questions and Answers: Making an Analysis Fit for Stakeholders with `/validate-data`**

*What is the checklist, and when is it run?*
The validate-data skill (`/validate-data`) belongs to the data plugin in Anthropic's knowledge-work-plugins GitHub repository. Its pre-delivery QA checklist is meant to be worked through before any analysis is shared with stakeholders. It places calculation, reasonableness and presentation checks alongside data quality checks.

*What if the analyst defines a metric differently from stakeholders?*
The calculation checks expect metrics to match stakeholders' definitions, and any deviation has to be noted.

*Do subtotals always have to equal the total?*
They should where that is expected. When the parts don't add up to the whole, the analysis should explain why, for example because of overlap. A separate calculation check verifies that the JOIN type suits the case (INNER vs LEFT) and that many-to-many joins haven't inflated counts.

*What makes a chart acceptable?*
Under the presentation checks, a bar chart's axis begins at zero, axes are labeled, and panels share consistent scales. The title conveys the insight instead of only naming the metric, and date ranges are given. Precision should be appropriate, with currency and percentages formatted consistently.

*What else must the write-up contain?*
It needs an explicit statement of known limitations and assumptions, plus documentation from which another person could recreate the analysis.

*Is "Power users generate more revenue" a sound finding?*
The skill lists it as an example of selection bias in segmentation, where a segment is defined by the very outcome being measured and the reasoning becomes circular. Those users became power users by generating revenue. "Users who completed onboarding have higher retention" has the same flaw, since they self-selected. Segments should rest on pre-treatment characteristics, not on outcomes.